**One field for the user, one for the record**

When denying a request, an AI security server for Inference hooks (only Claude Enterprise organizations have them) can address two readers. The end user can be given an explanation, which is disregarded if the verdict is allow and may fail to reach them when the denied frame is a file frame. The `inference_hooks_request_denied` compliance activity can be given the server's own identifier, which the user never sees and which must hold neither personal data nor anything from the request. The explanation goes in `deny_reason` and the identifier in `reference_id`.